# A pairing session on subagents and async tools

Two engineers are extending a client for Claude Managed Agents (beta, header `managed-agents-2026-04-01`). Their session is multiagent and has async tools.

**Ines:** The research subagent calls our `lookup_inventory` custom tool. Where do we see that request?

**Tomas:** On the primary thread too. The server cross-posts a subagent's blocking events there.

**Ines:** And the lookup runs on our side?

**Tomas:** Yes. The `agent.custom_tool_use` event gives us the name and input. If the call is allowed, we run it and send a `user.custom_tool_result` with the event ID in `custom_tool_use_id` and the output as content. Our Go worker spells that `CustomToolUseID`. Confirmations use `tool_use_id` instead, with the same event ID as the value.

**Ines:** I planned to collect calls whenever `session.status_idle` reports `requires_action`.

**Tomas:** With async tools the agent can carry on while a call waits for us. That idle event could arrive much later, or it could never arrive. We should answer each call when its tool-use event comes in.

**Ines:** What happens after our worker restarts?

**Tomas:** For a paused session, the starting point is `stop_reason.event_ids` on the latest idle event. With async tools that list can be incomplete, so we also go through the event history for calls still waiting on us.

**Ines:** Do we answer everything we find?

**Tomas:** No, there are two reasons to skip a call. One is that its session thread has terminated. The other is that the thread already shows an `agent.tool_result` or a `user.custom_tool_result` for the call that we didn't send.